The "typing…" indicator in a pet-store's help chat never switches off. A relay server between the browser and the Claude API watches the stream for one particular closing line, `data: [DONE]`, and clears the indicator only when that line appears. The relay dates from API version `2023-01-01` and was recently moved to `2023-06-01`.

Version `2023-06-01` changed the streaming server-sent events (SSE) in two ways that affect this relay. It removed the `data: [DONE]` event as unnecessary, so the awaited line is never sent. It also made all events named events, each labeled with a name, in place of data-only events, which carry a payload without one.

The developer deletes the `[DONE]` check and rewrites the relay to dispatch on event names. A default branch handles unfamiliar names, since Anthropic may add streaming event types within an API version.